**I saw a "Marketing" plugin for Claude. I assumed it's only a copywriting helper. Does it cover anything else?**

It covers more than copywriting. The Marketing plugin for Claude is built to create content, plan campaigns and analyze performance across marketing channels. It also maintains brand voice consistency, tracks competitors and reports on what's working.

The writing side comes as skills that you call by name. For example, /draft-content drafts pieces such as blog posts and landing pages, and /brand-review checks content against your brand voice, style guide and messaging pillars. If your admin manages plugins, the Marketing plugin may not be available to you yet.